# Troubleshooting Google MCP servers in Claude Desktop on third-party inference

When an organization's Google MCP server entry looks correct but users still can't work with it in Claude Desktop, the cause often sits in Google Cloud or on the network. Start from the symptom.

**Google blocks a user's sign-in.** Look at the user type under **APIs & Services → OAuth consent screen** in the Google Cloud Console. An **External** app that is still in testing admits only the people added as test users, so add the affected person. If all your users belong to your Google Workspace organization, **Internal** is the user type to choose.

**Sign-in succeeds, but a Google Workspace server refuses Claude's requests.** Servers such as Gmail or Drive need one more setting on the OAuth client. In the Google Cloud console, go to **Google Auth Platform > Clients** and select **Use this client for an AI-powered agent**. Without it the Workspace servers turn Claude away even for a signed-in user. Check it on a client you created earlier as well.

**BigQuery doesn't work for a user.** Verify two prerequisites:

- *Project setup.* The BigQuery MCP server must be enabled in the project that holds the data. The user needs the **MCP Tool User** role (`roles/mcp.toolUser`) as well as the BigQuery roles that their queries call for.
- *Firewall or proxy rules.* The device must be allowed outbound HTTPS to `bigquery.googleapis.com`, `accounts.google.com`, and `oauth2.googleapis.com`.